Advolve applies Claude's reasoning to five areas of its advertising platform, as listed in Anthropic's case study. These are end-to-end workflow automation across advertising platforms, real-time data validation and process integrity checks, dynamic budget allocation and optimization, multi-platform content generation and deployment, and complex decision-making for campaign management. Claude acts as the central orchestrator of the platform where this work takes place.